A font can fail a slide deck twice: once when the preview environment has no metric-compatible substitute for it, and again when the person opening the file runs an older Office install that lacks it. Both problems apply to the font that became Office's default after 2023. For that reason the pptx skill in Anthropic's anthropics/skills GitHub repository gives Claude the rule "Never default to Aptos," describing the font as unreliable on both ends.